**`us-east5` for customer-owned storage on Google Cloud Storage**

`us-east5` is the region Anthropic recommends for a Google Cloud Storage bucket used as customer-owned storage in Enterprise Frontier Safeguards (beta). The reason is that Anthropic reads and writes the bucket from `us-east5`. It isn't the only choice: any region in the **Google Cloud region** list of the Claude Console's **Connect storage** dialog works. Placing the bucket elsewhere can affect your network transfer costs.